**Q: When Anthropic says Claude secures source code "end to end," what steps does that actually include?**

Anthropic's cybersecurity solutions page on claude.com names five stages: threat modeling, discovery, verification, triage, and patching. According to Anthropic, Claude runs them on your codebase as one continuous loop. It carries context across every stage, so each finding arrives at the fix with its full history. By the time a vulnerability reaches patching, what was learned about it during threat modeling, discovery, verification, and triage is still attached to it. Anthropic links this capability to its blog post "Using LLMs to secure source code," dated May 27, 2026.